# How much can one connection tell you? An inventory of the session-level stream

A client may hold just one connection to a multiagent session in Claude Managed Agents (beta): `/v1/sessions/{session_id}/events/stream`, known as the primary thread. Each agent works in a separate session thread, and this stream condenses their activity.

## Delivered

- **Lifecycle of child threads:** `session.thread_created`, `session.thread_status_running`, `session.thread_status_idle` and `session.thread_status_terminated`.
- **Outbound messages:** `agent.thread_message_sent` when the primary agent gives a subagent a task or follow-up. It names the recipient in `to_session_thread_id` and `to_agent_name`.
- **Inbound messages:** `agent.thread_message_received` when a subagent reports or asks something. It names the sender in `from_session_thread_id` and `from_agent_name`. Both message events include `content`, and they complete the set of six thread event types.
- **Advisor consultations:** these reuse the same events. The reserved name `anthropic.advisor` marks them, appearing as `agent_name` on lifecycle events and as `from_agent_name` when the advice is delivered.
- **Workflow runs:** a workflow is a program written by the primary thread's agent and run by the server. The stream carries `workflow_run.*` events and all four lifecycle events for each run thread, with `workflow_run_id` on the created event.
- **Tool calls that need the client:** the server cross-posts them from any child thread, run threads included.

## Not delivered

- **A child thread's previews.** The `event_deltas[]` parameter previews text as the model generates it, but only for the thread that the connection reads. Watching a subagent write requires a second connection, to `/v1/sessions/{session_id}/threads/{thread_id}/stream`, with the same parameter.
- **A subagent's full activity.** The start, the end and blocking events are visible; the rest is on its own thread.
- **A run thread's prompt,** which remains on that thread's stream.